**Finding products that match a plain-language question**

A shopper who asks what gift would get a daughter interested in science needs products related to the question in meaning. One way to find them is to embed the question with Voyage AI, producing a vector, and to search a Pinecone index that already holds vectors for the product descriptions. Pinecone sends back the semantically similar descriptions. The Claude Cookbook shows this retrieval step in Python in its recipe "Retrieval-augmented generation using Pinecone", which dates from February 18, 2024 and targets the older claude-2.1 model.

```python
# vo is the Voyage client; index is the populated Pinecone index
question_embed = vo.embed([USER_QUESTION], model="voyage-2", input_type="query")
results = index.query(vector=question_embed.embeddings, top_k=5, include_metadata=True)
```